Claude Fable 5.2, Fable 5.1, and Fable 5 fall outside the plan's usage limits for standard seats on seat-based Enterprise plans. A person in such a seat can use these models only when their organization has enabled usage credits, the mechanism that pays for usage beyond what the plan includes. If the organization has left usage credits off, standard-seat users cannot run Fable models.